The Friday forecast is a scheduled skill that Travis Bryant, Anthropic's Head of US Mid-Market GTM (go-to-market), runs in Claude Cowork. It pulls opportunity records and submitted commits from Salesforce's Forecast tab, token spend from BigQuery, and notes from a handful of internal documents, then assembles them into a single-page web report. Bryant says it saves him about three hours per week.